A Model Context Protocol (MCP) server that is shutting down, or otherwise choosing to end a subscription, has a way to signal this under specification version 2026-07-28. Before closing the stream, it SHOULD send the JSON-RPC response to the long-lived `subscriptions/listen` request. That successful result contains only standard result fields and subscription metadata, with a subscription ID equal to the request's `id`:

```json
{"jsonrpc": "2.0", "id": 1,
 "result": {"resultType": "complete",
            "_meta": {"io.modelcontextprotocol/subscriptionId": 1}}}
```

Sending this completion result ahead of the close is called graceful closure.